A graduate student writing about equity in education technology wanted a company's own words on what it hoped AI would accomplish. Anthropic's ClassDojo case study supplied them. ClassDojo, which uses Claude to power AI teaching assistants, states its mission as "to give every child on Earth an education they love." The company envisions a future in which AI closes opportunity gaps and makes high-quality learning accessible to all. Brendan Kereiakes, ClassDojo's Product Lead for Core, Growth & Teacher AI, described the plan as "an ecosystem of AI-powered experiences for kids, families, and teachers." The student quoted the mission exactly and framed the closing of opportunity gaps as ClassDojo's vision, a goal the company is working toward through its work with Anthropic.